A developer who builds automations for local shops wants to see what a good first setup conversation with a business owner looks like, turn by turn, and how to tell whether it went right.

Anthropic's knowledge-work-plugins repository on GitHub has a file for this: `small-business/skills/smb-onboard/reference/examples/happy-path.md`. It belongs to smb-onboard, the onboarding skill of the Small Business plugin. The file holds example first-session transcripts between Claude and made-up owners, such as Maria, who runs a hardware store with three part-time employees, and Dev, from a two-person freelance design studio. A transcript is paired with pass criteria, a checklist of behaviors the session has to show, such as "Asked the interview questions one at a time." The developer can read the dialogue for pacing and wording, then check a session against the list item by item.